Anthropic's three update techniques for Claude Fable 5.2 each increase the user-facing text the model writes during long turns of tool calls. The first is a harness reminder, appended as a turn-scoped system message (beta), meaning a system message that applies to one turn. The second is system prompt text that asks for an opening line, brief updates and a closing recap. The third is one system prompt sentence requesting a one-line update every few tool calls. That sentence stands in for the reminder when the harness can't add it or the platform has no mid-conversation system messages.